No error is raised when the summary from threshold compaction (beta) on the Claude Messages API comes back cut short or does not appear at all because the limit was too small. The setting to check is the request's token limit, which also caps the summary. In C# and Go it is `MaxTokens`, in Java and PHP `maxTokens`, and in Python it is `max_tokens`.